Inheriting an older codebase, Priya finds that her company's Windows meeting client produces AI meeting summaries through an interface called `IMeetingSmartSummaryController`. Before extending the feature, she wants to check whether that interface is still the right one to build on.

It is not. The singleton hierarchy guide in the partner-built Zoom plugin, found in Anthropic's knowledge-work-plugins repository, lists `IMeetingSmartSummaryController` as deprecated in the Zoom Windows Meeting SDK and names `IMeetingAICompanionController` as its replacement.

The SDK hands out controllers, one per feature domain, from its root services rather than letting code construct them. The guide's path for AI Companion is:

```
IMeetingService → GetMeetingAICompanionController()
```

Priya should also follow the guide's general timing rule: controllers return `nullptr` when the app is not in a meeting, so she fetches `IMeetingAICompanionController` after the `MEETING_STATUS_INMEETING` callback and checks the pointer before using it.